**Postmortem: the latency climb that turned into an accuracy climb**

This is an illustrative failure in the `/claude-api hillclimb` workflow, which improves a Claude-powered app by running a fixed eval, changing one thing, and running it again.

**What happened.** A developer asked for faster responses with accuracy held steady. The goal was agreed in conversation but never written down. The session ended, and a new one picked up the work. Finding no recorded goal, it went back to climbing the score without saying so.

**Why the damage spread.** The goal controls more than a label. It names the primary target handed each round to the analyzer, the model that reads transcripts and proposes changes. It also names the metric in which the stopping condition is expressed. With the goal lost, both pointed at accuracy.

The roles of the metrics flipped too. Every recorded metric apart from the target is a guardrail, meaning it may not regress outside noise and the loop makes no attempt to improve it. Accuracy should have been the guardrail, and latency the target.

**Corrective actions.**

1. Record the goal in `_state.json` as a `goal` object with `target`, `direction` and `hold`:

```json
"goal": {"target": "latency_s", "direction": "lower", "hold": ["accuracy"]}
```

2. Add `latency_s` to `perf_fields` in the same file. Nobody had picked it as a display column during build-eval, the earlier stage that creates the eval, but a latency goal forces the column. A cost goal forces `cost_usd` in the same way.
3. Phrase the stopping condition against `latency_s`, with accuracy required to stay within noise of the baseline.